claude.ai MCP connectors are loaded by the Claude Agent SDK when the session authenticates with your claude.ai login, regardless of `settingSources` (`setting_sources` in Python). They are not loaded when `CLAUDE_CODE_OAUTH_TOKEN` holds a token from `claude setup-token`. Passing `mcpServers: {}` does not suppress them. To disable the connectors, set `strictMcpConfig: true`, set `disableClaudeAiConnectors: true` in settings, or set `ENABLE_CLAUDEAI_MCP_SERVERS=false` in `env`.